**If I switch Claude Code's voice dictation to tap mode and the key is Space, won't every space I type kick off a recording?**

No. In tap mode, which you enable with `/voice tap` in the Claude Code CLI, the first tap of `Space` begins a recording when the prompt input is empty. Once you are typing a message, the input has text in it, so `Space` types an ordinary space between your words.

There is one case where a tap records with text already in the prompt. If a tap-mode recording stopped by itself and you haven't edited the words it left behind, you can put the cursor at the end of them and tap `Space` to resume dictating.